Moving a Claude-powered Java service from an older JDK to a newer one does not force a rewrite of its Claude API calls, provided both JDKs are supported. The calls are identical across all supported versions, and support begins at Java 8 and covers later releases. That range applies to `anthropic-java`, the Anthropic Java SDK library.